**Questions and answers: Poll for Work on Google Cloud (Anthropic managed)**

*What does Poll for Work do?*

It is a beta `GET` endpoint at `/v1/environments/{environment_id}/work/poll` that long polls for work items in a self-hosted sandbox environment's queue. The string `environment_id` in the path selects the environment. The pre-built environment worker in the SDKs and CLI calls it automatically, so direct calls are not required.

*When does a work item appear in the queue?*

Creating a session queues one, and so does sending new messages to a long-dormant session. The environment worker picks up that work by polling and runs it in a self-hosted sandbox.

*How is the request written for Google Cloud (Anthropic managed)?*

The host is `claude.googleapis.com`. The project, the `global` location and the workspace come first in the path, followed by `/invoke` and then the endpoint path. The bearer token comes from `gcloud auth application-default print-access-token`.

```bash
curl https://claude.googleapis.com/v1/projects/$ANTHROPIC_GOOGLE_CLOUD_PROJECT/locations/global/workspaces/$ANTHROPIC_GOOGLE_CLOUD_WORKSPACE_ID/invoke/v1/environments/$ENVIRONMENT_ID/work/poll \
    -H 'anthropic-version: 2026-10-21' \
    -H 'anthropic-beta: managed-agents-2026-04-01' \
    -H "Authorization: Bearer $(gcloud auth application-default print-access-token)"
```

*What comes back?*

The endpoint returns a `BetaSelfHostedWork` object. In the example 200 response for Poll for Work, that object has `"type": "work"` and `"state": "queued"`. Its `data` field is an object with an `id` and `"type": "session"`. The same response carries the work item's own `id`, the `environment_id`, a `metadata` object and a `secret`. The remaining fields are `created_at`, `acknowledged_at`, `started_at`, `latest_heartbeat_at`, `stop_requested_at` and `stopped_at`.